Planning irrigation for a vineyard means one tool call after another: soil sensors, rainfall history, pump capacity. The developer, working in Python with Claude Haiku 4.5, keeps raising the response limit only to make room for a bigger reasoning allowance, believing the allowance always has to be the smaller number.

That rule has an exception. In manual extended thinking on the Claude API, `budget_tokens` (a target for thinking tokens, not a strict cap) must normally be less than `max_tokens`. Interleaved thinking, where Claude thinks between tool calls, counts the budget across all thinking blocks of one assistant turn, meaning the entire tool-use loop. The budget can therefore be the larger value. On Claude Haiku 4.5, a beta header enables interleaving:

```python
import anthropic

soil_tool = {
    "name": "soil_reading",
    "description": "Get soil moisture for a vineyard block.",
    "input_schema": {
        "type": "object",
        "properties": {"block": {"type": "string", "description": "The block name."}},
        "required": ["block"],
    },
}

response = anthropic.Anthropic().beta.messages.create(
    model="claude-haiku-4-5-20251001",
    max_tokens=16000,
    thinking={"type": "enabled", "budget_tokens": 24000},
    tools=[soil_tool],
    messages=[{"role": "user", "content": "Which blocks need water this week?"}],
    betas=["interleaved-thinking-2025-05-14"],
)
```

Claude 4.7 and later models reject manual extended thinking with a 400 error.